# Before and after: a hotel room search tool for Claude

A user-defined tool is an object in the top-level `tools` parameter of a Claude API request. It has a `name`, a `description`, an `input_schema` written in JSON Schema and, optionally, `input_examples`.

**Before**

```json
{
  "name": "hotel.search rooms",
  "description": "Finds rooms.",
  "input_schema": {
    "type": "object",
    "properties": {
      "check_in": {"type": "string"},
      "bed": {"type": "string"}
    }
  }
}
```

**After**

```json
{
  "name": "hotel_search_rooms",
  "description": "Lists rooms that are free on a given check-in date, with the nightly price in EUR. Use it when a guest asks about availability, not to make or cancel a booking. The optional bed parameter narrows results to one bed type. It returns nothing about parking or meals.",
  "input_schema": {
    "type": "object",
    "properties": {
      "check_in": {"type": "string", "description": "Arrival date as YYYY-MM-DD"},
      "bed": {"type": "string", "enum": ["single", "double"], "description": "Bed type to filter by"}
    },
    "required": ["check_in"]
  },
  "input_examples": [{"check_in": "2031-04-09", "bed": "double"}]
}
```

**The name.** Tool names must match `^[a-zA-Z0-9_-]{1,128}$`, which rules out the dot and the space in the first version and caps the length at 128 characters.

**The description.** Two words became four sentences, meeting the guideline of at least 3–4. Nothing else in a definition influences tool performance as much. The new text covers purpose, when to use the tool and when not to, the effect of a parameter, and what the tool leaves out.

**The schema.** Listing `check_in` under `required` makes it mandatory. `bed` stays optional, but `enum` restricts it to two values, and both properties gained their own `description`.

**The example.** The date is a format-sensitive input, one of the cases that `input_examples` is meant for, along with nested objects and complex inputs. Every example must be valid against `input_schema`. Examples add to a clear description, which still comes first.